**I'd like to shrink a conversation at a natural break, say after a user closes a support topic. Can I trigger that myself on the Messages API?**

You can, with on-demand compaction, which summarizes the messages you send. It arrived in beta for the Messages API on the Claude API on September 14, 2026. Add the `compact-2026-09-04` beta header and send the top-level `compaction` parameter. Timing is up to you, so the end of a topic is a valid trigger, and the compaction request can run in the background. The API returns a signed `compaction` block, which you send first on later requests in place of the messages it summarizes.